# Troubleshooting EFS customer-owned storage on Amazon S3

These entries cover the AWS resources for customer-owned storage in Enterprise Frontier Safeguards (EFS), a Claude Platform beta that stores Sealed Safety Data in your own bucket. **Test setup** is the check in the Claude Console's **Connect storage** dialog.

## A later Terraform apply fails at the bucket

Look for `terraform.tfstate` in the folder where you applied the file. The Console's Terraform file has no backend block, so state is stored in that folder, and losing it causes this failure. Restore the state, or run `terraform import` for the resources. To avoid a repeat, retain the entire folder, `.terraform/` and `.terraform.lock.hcl` included.

## Anthropic lost access after an apply in an older setup's folder

Some earlier setups have IAM roles with fixed names, such as `anthropic-efs-ingest`. Applying a file that creates seven roles in such a setup's Terraform folder deletes those roles, which cuts Anthropic off. A fixed-name setup that passed **Test setup** should stay as it is, along with its storage destination.

## Test setup fails on a self-built bucket's encryption

Check how default encryption refers to the KMS key. Only the key ARN passes. Replace an alias name, alias ARN or bare key ID with it.

## Test setup fails on a self-built bucket's lifecycle rules

Two conditions fail the test: one of the CloudFormation template's required rules is absent, or some other rule expires objects. Make the rules match the template, with no additions. The S3 Inventory configurations and bucket policy must also be copies of the template's.